After once losing his setup to a bad edit, Raúl, a freelance developer, began copying his Claude Code configuration to a dated folder every Friday. He wonders whether the tool keeps any history of its own.

It does. Claude Code 2.1.20, released January 27, 2026, changed config backups to be timestamped and rotated to prevent data loss. Rotation keeps the 5 most recent backups, so the history is limited to those five rather than growing without end.

To find them, Raúl should know about a later move: Claude Code 2.1.47 (February 18, 2026) relocated config backup files from the home directory root to this folder:

```
~/.claude/backups/
```

If he wants a copy older than the latest 5, his own Friday archive still serves that purpose.